**Q: Our dashboard shows a lot of Claude Code sessions running past half an hour. My read is that those are people doing deep, focused work rather than quick fixes. Does that match how others classify them?**

It matches the classification in the Claude Code ROI guide from the anthropics/claude-code-monitoring-guide repository. The guide uses session duration, meaning how long a developer stays in a Claude Code session, to identify engagement patterns, and it sorts sessions into three groups. Sessions under 5 minutes count as quick questions or fixes. Those lasting 5-30 minutes are classed as feature development. Anything over 30 minutes is treated as a deep work session, which is where your long sessions would fall.